Two Mythos models, Claude Mythos 5.1 and 5.2, can use keep-tail compaction through InvokeModel. So can Claude Haiku 5.5; Claude Sonnet 4.6, 5, 5.5 and 5.6; Claude Opus 4.6, 4.7, 4.8, 5, 5.5 and 5.6; and Claude Fable 5, 5.1 and 5.2. The feature, enabled by the beta `compact-2026-09-04`, condenses earlier turns into a summary and resends the latest turns verbatim. These 16 models form the supported set on Amazon Bedrock (bedrock-runtime).